Refreshing a list of sessions over and over is how one developer of a garden-planning app has been checking on her agent while it drafts planting schedules. What she really wants is to watch the work unfold and say something when the agent goes off course.

The `ant` CLI has a command for this. `ant beta:sessions connect` attaches a terminal to an existing Claude Managed Agents session, loads the transcript so far and keeps following it live as the agent works:

```bash
ant beta:sessions connect sesn_011CZkZAtmR3yMPDzynEDxu7
```

The attached terminal also accepts input. She can send the agent a message, interrupt it, or allow or deny a tool call that is waiting for approval. The session must already exist, the CLI must be version 1.32.0 or later, and this form of the command needs an interactive terminal.